**Code review: a Python logger for fallback credit retries**

This helper takes the parsed JSON body of a Claude API response to a retry. The retry redeems a fallback credit token, part of a beta that discounts cached tokens when a refused request moves to another model.

```python
def log_retry(response, logger):
    usage = response["usage"]
    logger.info("retry ok, credit applied, cache writes=%s",
                usage["cache_creation_input_tokens"])
```

**Comment 1.** The message assumes that success means a discount. A best-effort retry completes even when its token fails, and it is then charged at the normal price. Record `usage.fallback_credit.status.reason` so that we can find the cause.

**Comment 2.** One field is half the picture. The credit lowers `cache_creation_input_tokens` and raises `cache_read_input_tokens` by the same number, so log both.

**Comment 3.** A redeemed token may move nothing. The amount can be zero, for instance when the fallback model already has the prompt in its cache.

```python
def log_retry(response, logger):
    usage = response["usage"]
    status = (usage.get("fallback_credit") or {}).get("status") or {}
    logger.info("writes=%s reads=%s reason=%s",
                usage["cache_creation_input_tokens"],
                usage["cache_read_input_tokens"],
                status.get("reason"))
```

**Comment 4.** Two conditions sit outside this function and need checking in the caller. The first request must carry the beta header `fallback-credit-2026-07-01`, because a refusal has no token otherwise; send it on everything that might be refused. The retry must also go out within 5 minutes, since an expired token leaves it paying the cache write price.